Which agents exist, what does this one look like, and which versions does it have? Each question has its own `GET` request in Claude Managed Agents (beta). The overview comes from `/v1/agents`, the operation named ListAgents. One agent's details come from `/v1/agents/{agent_id}`, which is GetAgent. Appending `/versions` gives `/v1/agents/{agent_id}/versions`, or ListAgentVersions. Go code reaches them as `client.Beta.Agents.List`, `client.Beta.Agents.Get` and `client.Beta.Agents.Versions.List`, while Python and TypeScript use `client.beta.agents.list`, `client.beta.agents.retrieve` and `client.beta.agents.versions.list`.